A developer runs a homework-help app that sends quick spelling questions to one Claude model and long essay reviews to another. Students complain about slow answers, and she has been timing calls with hand-written log lines. Before adopting something better, she wants to know whether it would force her onto a single model.

OpenTelemetry tracing on Claude Platform fits, and it is available on every Claude model. OpenTelemetry is a vendor-neutral standard in which a trace records one request through a system and a span is one step in that trace. Her app can keep `claude-haiku-5-5` for spelling and `claude-opus-5-5` for essays, because model choice does not restrict whether requests can be traced. She can set up SDK tracing, API tracing or both, then study latency in the observability platform that she already has.